**Showing just the folder name in a Claude Code status line**

Only the last part of the directory path appears after 📁 in Claude Code's multi-line status line example, which runs in the customizable bar at the bottom of the interface. Each language strips the leading path its own way: `os.path.basename` for Python, `path.basename` for Node.js and the `${DIR##*/}` expansion for Bash. The value being shortened is the stdin JSON field `workspace.current_dir`.

```python
directory = os.path.basename(data['workspace']['current_dir'])
```

```javascript
const path = require('path');
const dir = path.basename(data.workspace.current_dir);
```